Permission suggestions in the Claude Agent SDK for TypeScript are what allow an SDK consumer to display permission options. Version 0.2.49 changed when they are filled in: from that release, the suggestions were populated when safety checks trigger an ask response. An application built on the SDK could then present permission options in that case.